A developer making a support bot for a weather-data service has been cutting the service's API reference down to a one-page summary, worried that the full text would crowd out the conversation. With an Agent Skill, that trimming is unnecessary. A Skill is a directory with a `SKILL.md` instruction file and any bundled files, all kept on a filesystem that Claude reads on demand.

Reference files, data, and documentation in that directory use no context tokens until Claude actually reads them. Authors are therefore encouraged to bundle comprehensive resources, including complete API docs, extensive examples, and large datasets. The developer can store the whole reference, the sample requests, and the station data as separate files and point to them from `SKILL.md`. A file begins to count against the context window only at the moment it is read.